Writing your own tool loop against the Claude Messages API in Python means walking the response content, executing each requested tool with its name and input, and sending the result back to Claude:

```python
for block in response.content:
    if block.type == "tool_use":
        result = execute_tool(block.name, block.input)
```

Do this when `stop_reason` is `"tool_use"`; `execute_tool` is code that you supply. One exception applies: a request that enables the beta Resumable Messages feature may have its tool calls in earlier responses of the same turn. For most projects, running tools, formatting results, and managing the conversation are better left to the tool runner.